Why can a review summary vanish long before the review case beside it in an Enterprise Frontier Safeguards (EFS) customer-held S3 bucket? Every object starting with `review-` gets `review_expiry_days`, for current versions and again for noncurrent ones, from `anthropic-efs-review-expiry`. Summaries match a second rule too, and the shorter limit wins. That rule applies the timing used for `transcripts/`: expiry after `transcripts_expiry_days`, then 3 days as a noncurrent version. It filters on `review-summaries/` and is called `anthropic-efs-review-summaries-expiry`. If `review_expiry_days` is the lower number, it governs the summary instead.